The written-consent skill in Anthropic's claude-for-legal corporate-legal plugin tells Claude what to do once a precedent consent has been selected from the repository. Claude reads it and extracts four things: the resolution language, the recital structure, the authorization language, and any specific conditions or carve-outs. It then notes any differences between the prior action and the current one that will need to be updated in the draft.